`extract-batch.js` is the workflow that does the extraction in clinical-note-extract, a skill in Anthropic's anthropics/healthcare repository. It runs one `note-extract-worker` agent for each note and gives that agent no tools, since note text is treated as untrusted. The workflow returns one schema-enforced record per note. Workers hand back only what they read, and every check is left for the validation step that comes afterwards.